**Giving every user a ready-made project**

An organization may want all of its users to start with the same project, such as one for drafting release notes in the company's format, with instructions for Claude already written. Claude Desktop on third-party platforms (3P) supports this from version 20.10192.0 onward. Bring the devices up to that version before touching the configuration, because older releases don't know the key involved. After the update, the administrator lists the prepared projects in `managedProjects`, and they are added to each user's projects.